Moving a print shop's quote bot from PHP to Java, a developer spots a familiar class name in the Java SDK and tries to call `new` on it with the old definition array.

The class is `BetaRunnableTool`, which joins a tool's description to the code that runs it for the tool runner, the beta SDK helper that executes Claude's tool calls. The name is shared but construction differs. PHP uses a constructor from `Anthropic\Lib\Tools`:

```php
$calculateSum = new BetaRunnableTool(
    definition: [/* name, description, input_schema */],
    run: fn (array $input): string => (string) ($input['a'] + $input['b']),
);
```

Java uses a factory method from `com.anthropic.helpers`, given an input class and a lambda:

```java
BetaRunnableTool calculateSum = BetaRunnableTool.of(
    CalculateSum.class,
    input -> BetaToolResultBlockParam.Content.ofString(
        String.valueOf(input.a + input.b)));
```

A Ruby port would take a third route and subclass `Anthropic::BaseTool`.